"List local sessions" is the Claude Compliance API endpoint that returns a list of local sessions, one of the two session kinds the API covers (the other is remote sessions). It is called like this:

```
GET /v1/compliance/apps/sessions/local
```

The API key sets its reach: the listing spans the organizations that the key may read. The path contains no session ID or organization ID.